**Q: I remember that enabling the sandbox in the TypeScript Agent SDK would just carry on without it if the machine lacked the dependencies. Now my query errors out and exits. Is that a bug?**

No, it was a deliberate change. Version 0.2.91 of the Claude Agent SDK for TypeScript changed the `sandbox` option so that `failIfUnavailable` defaults to `true` when you pass `enabled: true`. If sandbox dependencies are missing, `query()` emits an error result and exits instead of silently running unsandboxed.

To allow graceful degradation, opt in explicitly:

```ts
sandbox: { enabled: true, failIfUnavailable: false }
```

With that setting, a machine that is missing the sandbox dependencies can run the query without a sandbox, so choose it only when that outcome is acceptable.